A customer-held bucket, a bucket that an Enterprise Frontier Safeguards (EFS) customer holds themselves, is attached to the customer's linked workspace on Claude Platform. It stays attached there, together with any key, when the platform reroutes the customer's traffic to the workspace without EFS. The action that detaches the bucket is archiving the linked workspace. Archiving can't be undone, and afterward the workspace's files and message batch results can't be downloaded or deleted.